Forty route-planning instruction folders had been in a bike-share operator's Claude Enterprise workspace for a year before automated checks were enabled. A week later, only the two newest uploads had been checked, and the admin suspected a bug.

This matches how **Plugin security scanning** treats custom Agent Skills, which are folders of instructions, scripts and resources for Claude. Once the setting is on, it scans Skills that members then upload or edit in claude.ai or Claude Cowork. Skills that were already in the organization at that moment are outside its reach, so the admin should put the older forty through the manual review checklist.

There is a second exclusion. Scanning doesn't apply to organizations with certain data handling configurations, such as customer-managed encryption keys (CMEK), zero data retention (ZDR), or HIPAA readiness.